Wiz integrates with Claude by way of the Claude Compliance API, and the integration maps identity relationships and tracks model usage across the enterprise. These two functions sit alongside the Wiz connector's discovery of AI projects, models, and users. For a Claude Enterprise organization, the Primary Owner is the only role that can enable the Compliance API, after which an access key is created and the instance is connected to Wiz.